An agent that writes a file or updates a record the moment Claude streams a tool call can end up acting for a response that is then declined. Having streamed a tool call does not protect a response from being stopped by a safety classifier. That late stop is a streaming refusal, and the guard against it is to hold any tool that changes something until the stop reason has arrived.